**Recording the Bash commands that succeeded in Claude Code**

To keep a file of the shell commands Claude ran successfully through the `Bash` tool, pull the command string out of the hook's stdin JSON and append it to `~/.claude/command-log.txt`:

```bash
jq -r '.tool_input.command' >> ~/.claude/command-log.txt
```

Register that line as a `"type": "command"` hook in your Claude Code settings, with `"matcher": "Bash"` so other tools are skipped. The event to use is `PostToolUse`, because it fires once a command has succeeded, which makes `tool_input.command` a record of what was executed.